Tony Chang, AI Studio Product Lead at Asana, is a featured speaker in the on-demand webinar "How Anthropic and Asana transform work at scale with AI agents." He shares Asana's real-world journey from early AI experimentation to production-ready AI systems. The webinar lists this topic as "From experimentation to scale" and describes it as Asana's evolution from early AI prototypes to AI Studio success with agentic workflows.